Marisol manages a dental practice and has four proposals for new scheduling software sitting in her inbox. Each is laid out differently, and she cannot tell at a glance which one is the better deal. Claude can do this comparison in a chat. She uploads the four proposals and tells Claude what matters for her decision, such as monthly cost and contract length. Claude reads each proposal completely, extracts the pricing and terms, identifies the differences that bear on her choice, and creates a comparison spreadsheet that sets the vendors side by side. Her stated priorities are part of the input: the proposals supply the raw details, and her description of the decision tells Claude which of those details to put forward.